Hannah, a data engineer, reuses a report that groups Claude for M365 traces by `organization.id` and subscription tier. For members who sign in through the Enterprise Admin Console, both columns come back empty, although their email addresses are present.

Those fields belong to the span attributes marked "Claude sign-in only". The add-in sends them to a custom OpenTelemetry collector only when users sign in with a Claude account or a Claude for Government sign-in. On the `agent.query` root span they include `user.email`, `user.bucket`, `user.account_uuid`, `organization.id`, `org.rate_limit_tier` and `org.type`.

Two exceptions apply. Members who sign in through the Enterprise Admin Console get `user.email`, `user.bucket` and `user.account_uuid`, and no other attribute with this mark. Claude for Government sign-ins never get `org.rate_limit_tier`, the subscription tier. For her Enterprise Admin Console members, Hannah can group by `user.account_uuid` or `user.email`.